Beatriz already has a drone camera mount saved from her engineering software and wants Claude to widen it. She has been describing it from scratch, one dimension at a time.

Claude 3D Builds, in beta on Pro, Max, and Ultra plans, can import existing work. One way is to drag a STEP, STL, 3MF, or OBJ file onto an open design. The other is to attach a file in a chat and say, "Open this in a 3D Builds artifact." The chat route accepts those four formats plus DXF and SVG.

STEP files can be as large as 400 MB, though big ones are slow. 3D Builds can't open other computer-aided design (CAD) formats, so if the mount is saved in one, Beatriz first exports a STEP file from her CAD program.